**"This computer is ready for Claude's workspace"**

A device that shows the message **This computer is ready for Claude's workspace** can run the virtual machine that Claude Desktop uses for tasks. The message appears after the user opens the downloaded Claude Desktop readiness check. Pick the build that matches the hardware, since Windows and Linux each have an x64 and an arm64 download while macOS has one universal download, five in total. The macOS link is:

```
https://claude.ai/api/desktop/darwin/universal/cowork-readiness-check/latest/redirect
```

The Linux builds (Claude Desktop on Linux is in beta) run in a terminal and report success as `Result: SUPPORTED`.